# Design note: an internal catalog of Skills built on the Claude API

Our catalog service registers Skills through the Claude API's beta Create Skill endpoint (`POST /v1/skills`) and stores the returned `BetaSkill` object. These are the schema and error-handling decisions.

**Label column.** We store `display_name` as a non-null column of up to 255 characters with no uniqueness constraint. The request parameter is optional and accepts a string or null, yet the returned Skill always has a value, because an omitted label is derived from the `name` in the SKILL.md frontmatter. The label is a single line intended for human readers, and duplicates are allowed.

**Version column.** The `latest_version_id` column is also non-null, since every Skill has at least one Skill Version. It records the newest version, which is the one that `latest` references resolve to.

**Origin column.** The `source` field arrives as an object like `{"type": "custom"}`, and we store its `type`. The column accepts four values. A `"custom"` Skill was authored by the platform user and stays private to their workspace. An `"anthropic"` Skill is published by Anthropic, shared and read-only. `"anthropic_example"` marks a sample Skill from Anthropic, and `"plugin"` marks one resolved from an installed plugin.

**Failure logging.** On an error we log the HTTP status together with `error.details.error_code`. A 503 may carry `cmek_context_unavailable`. A 400 may carry `storage_quota_exceeded`, `organization_on_hold`, `cmek_key_disabled`, `cmek_key_network_blocked` or `claude_code_key_creator_not_member`. A fallback branch covers the general HTTP errors that the endpoint can also return.